Following an acquisition, a ticketing company must move its services from Amazon's cloud to Microsoft's. One service has Claude edit venue seating-chart files, and its owner fears having to rebuild that capability from scratch after the move.

The service relies on the text editor tool, with which Claude views, creates and edits files. It is available through the Messages API on all models, across these platforms:

- Claude API
- Amazon Bedrock
- Amazon Bedrock (bedrock-runtime)
- Claude Platform on AWS
- Claude Models on Google Cloud (Anthropic managed)
- Claude Models on Google Cloud (Google managed)
- Microsoft Foundry

Its status is stable on each one, so the team can continue using it on Microsoft Foundry. If the migration also changes the model, the developer matches the tool version to it and rechecks overhead: `text_editor_20250728` adds 974 input tokens on Claude 4.7 and later models and Claude Mythos Preview, and 745 on Claude 4.6 and earlier.